The Claude Cookbook recipe "Using Haiku as a sub-agent" shows that an extraction sub-agent is limited by the documents it receives. Apple's Q3 FY2023 PDF held only the condensed consolidated statements of operations, balance sheets and cash flows. It lacked Management's Discussion and Analysis (MD&A), where management typically explains the drivers of sales changes. In the sample output, Claude Haiku 5.5 stated that identifying the specific factors would require the full Form 10-Q or the earnings release commentary.